# Design note: two ways to build a Foundry client, one way to call Claude

A TypeScript module that reaches Claude via Microsoft Azure AI Foundry can support both authentication methods of `@anthropic-ai/foundry-sdk`, the Anthropic SDK for Microsoft Foundry. The methods differ only in how the `AnthropicFoundry` client is built, so the design gives each its own factory function and shares the request code.

```ts
import { AnthropicFoundry } from '@anthropic-ai/foundry-sdk';
import { getBearerTokenProvider, DefaultAzureCredential } from '@azure/identity';

function clientWithApiKey() {
  return new AnthropicFoundry({
    apiKey: process.env.ANTHROPIC_FOUNDRY_API_KEY,
    resource: 'example-resource',
  });
}

function clientWithAzureAD() {
  const credential = new DefaultAzureCredential();
  const scope = 'https://ai.azure.com/.default';
  const azureADTokenProvider = getBearerTokenProvider(credential, scope);
  return new AnthropicFoundry({ azureADTokenProvider, resource: 'example-resource' });
}

async function greet(client: AnthropicFoundry) {
  const message = await client.messages.create({
    model: 'claude-sonnet-5-6',
    max_tokens: 1024,
    messages: [{ role: 'user', content: 'Hello, Claude!' }],
  });
  return message.content;
}
```

**The key factory.** `clientWithApiKey` needs two options: the key, read from the `ANTHROPIC_FOUNDRY_API_KEY` environment variable, and the Foundry resource name.

**The Azure AD factory.** `clientWithAzureAD` uses Azure AD (Microsoft Entra) authentication. It creates a `DefaultAzureCredential`, pairs it with the scope `https://ai.azure.com/.default` as the second argument of `getBearerTokenProvider`, and passes the provider to the constructor. No `apiKey` appears in that call, because the token provider is used instead of a key.

**The shared request.** `greet` accepts a client from either factory. It sends one user message to `claude-sonnet-5-6` with `max_tokens` set to 1024 and returns `message.content`, without needing to know which credential the client holds.